**I'm writing the checklist for the second half of our self-hosted Claude Managed Agents upgrade. Running work is already stopped. What steps remain?**

Three stages are left, in this order:

1. **Back up the database.** Dump it with `pg_dump` and encrypt the dump with the `age` tool.
2. **Start the new release.** It migrates the database first and then starts your server.
3. **Check the result.** Start a test session and ask the agent to run a command.

Add a hard stop after stage 1. Any error from the backup command means the backup isn't usable, so fix the cause and make it again before starting the new release. The migration changes the database schema in a way you can't undo, and a rollback might require restoring that backup. A patch release, where only the third version number changes, has no migration and lets you skip the backup.